**Keeping the fork's ID when a run fails**

Whether a failed forking run leaves a usable session ID depends on how it failed. After an error result, the message loop has already stored the new ID; after a connection or process failure, no result message was yielded. Code following the loop needs protection, because the Claude Agent SDK's single-shot `query()` throws (TypeScript) or raises (Python) once it has yielded an error result. Wrap the loop in `try`/`catch`, or `try`/`except` in Python.

```typescript
import { query } from "@anthropic-ai/claude-agent-sdk";

const sessionId = "..."; // session to fork
let forkedId: string | undefined;

try {
  for await (const message of query({
    prompt: "Outline an OAuth2 approach",
    options: { resume: sessionId, forkSession: true, maxTurns: 5 }
  })) {
    if (message.type === "system" && message.subtype === "init") {
      forkedId = message.session_id;
    }
  }
} catch (error) {
  console.error(`Session ended with an error: ${error}`);
}

console.log(`Forked session: ${forkedId}`);
```